**Switching output styles from inside a Claude Code session**

*Question:* Quick one. How do I change the output style mid-session, and how do I see which ones exist?

*Answer:* The `/output-style` command in Claude Code does both jobs. Use it to list the output styles, or give it a style name as the optional argument to switch to that style. To move to the concise style, for example, send this as the start of your message:

```
/output-style concise
```

The full form is `/output-style [style]`, where the brackets mean the style name can be left off. Check your version if the command isn't there, because it requires Claude Code v2.1.269 or later.